**Q: I'm new to this. Why is the single-agent-loop skill so cautious about adding a sentence or two to the main agent's prompt?**

According to the skill, which lives in Anthropic's single-agent-loop-kit repository, any edit to the main agent's prompt or tool list reaches every task. It gives two reasons. Each sentence and each tool definition is paid for on every call, and the edit can change how unrelated tasks are routed. So when Claude makes a change, such as folding a subagent into a skill, it keeps edits to the main prompt and tool list as small as the change allows. It also states in `change.md` exactly what it edited there.